**Several rounds into improving my Claude-based app, the cases we analyze keep scoring higher while the held-out ones haven't moved. What should I check?**

Check how the split was drawn. In eval hill-climbing, train is the set the analyzer reads to propose changes, and test is the held-out set it never opens. A healthy train gain beside a flat test score is the signature of a train slice selected for low baseline scores.

Such a slice rises for two reasons: the analyzer tunes for unusual tail cases, and low scorers regress toward the mean on a re-run. The test score is the result, so a flat one means no demonstrated improvement. Prevent this by drawing the split at random, stratified by `tags[0]`, and confirming after the baseline that train and test means agree within noise.